Team plans came first and Enterprise plans were scheduled to come afterward, with Anthropic's wording on September 24, 2026 being "Rolling out now on Team plans, with Enterprise to follow." The rollout in question was a beta capability for Slack channels in which Claude can use a person's own connectors, such as their drive, for that person's requests. It belongs to Claude Tag (beta).